**Q: What does the Anthropic Java SDK throw when the connection drops during a Claude API call? I was looking for something like `APIConnectionException`.**

Network failures surface as `AnthropicIoException` in Java; `APIConnectionException` is the PHP SDK's name. All of the Java classes live in `com.anthropic.errors.*`, and the ones tied to HTTP statuses are:

- `BadRequestException` for 400
- `UnauthorizedException` for 401
- `PermissionDeniedException` for 403
- `NotFoundException` for 404
- `UnprocessableEntityException` for 422
- `RateLimitException` for 429
- `InternalServerException` for 500 and above

The base class is `AnthropicServiceException`. Watch the capitalization of the network class: Java spells it `AnthropicIoException` with a lowercase "o", whereas the C# SDK has `AnthropicIOException`.